Comprehension scaffolds do not help enough when a young student cannot yet read the lesson's text aloud with fluency, because what that student needs first is decoding or fluency intervention, delivered separately. Read-aloud can give access to the text in the meantime, but only as a bridge while the intervention is in place and never as a replacement for it. That is the position the `k12-lesson-differentiation` skill takes in its foundational literacy flag, which appears in English language arts plans for K–5 only, where applicable.